**MCP tool search in the Claude Agent SDK**

Tool search is a Claude Agent SDK feature for agents that have many MCP (Model Context Protocol) tools configured. It withholds tool definitions from the context and loads only those that Claude needs for each turn. Without it, a large set of definitions can take up a significant portion of the context window. Tool search is enabled by default, so you don't have to turn it on.